**I want to track which deployment runs have started but not resolved. What key do I store?**

Store `data.id` from the `deployment_run.started` event. For Claude Managed Agents webhooks (beta), that value is the run ID, and the `deployment_run.succeeded` or `deployment_run.failed` event for the same run carries an identical `data.id`. Insert a record on `started`, then close it when either outcome arrives with the matching ID. `succeeded` means the run created its session, and `failed` means it did not.

Your tracker will cover scheduled runs only. Manual runs of a deployment emit no `deployment_run` events, so they never enter it.